**Grader for my Claude eval fails outputs saved under the "wrong" filename, but the task never names a file. Model problem or my problem?**

The case is at fault. It is under-specified: a required output, filename or format was left unstated, so add the filename to the prompt.

Avoid overcorrecting, because the opposite failure exists too. An over-specified case turns the prompt into a step-by-step recipe and leaves the model nothing to decide.

A useful test for success criteria is to imagine two independent domain experts shown the same output. They should agree on pass vs fail. A criterion such as "write a good summary" doesn't meet that bar, since it admits reasonable disagreement, and scores then reflect grader opinion as much as model capability.